"Attach the Opus 5.5 system doc," says a ticket for a ferry timetable chatbot. The developer who picks it up finds two candidates with nearly the same name and cannot tell which one the product manager meant.

The two Claude Opus 5.5 documents differ in content and in location.

The **system prompt** is the prompt that the model uses on claude.ai and the Claude apps. It sits in the release notes on platform.claude.com: https://platform.claude.com/docs/en/release-notes/system-prompts/claude-opus-5-5

The **system card** covers safety evaluations and deployment decisions for the model. It is hosted on www.anthropic.com: https://www.anthropic.com/claude-opus-5-5-system-card

One question to the product manager settles it. If she wants to see how the model is prompted in Anthropic's own apps, the platform.claude.com link belongs on the ticket. If she wants the safety results, the www.anthropic.com link does.